Three facts about a wine-cellar tracker's connector sit on a sticky note: Community listing, not yet published, two server addresses. Its maker hopes that collectors can open an account at the moment they add the connector in Claude.

That experience is sign-up from a connector, which offers **Continue with Claude** in a dialog box and belongs to the signing in with Claude beta. Each line on the note is a blocker. The connector needs a Verified listing, and a Community listing does not qualify. The listing has to be published. It also must have one server address.

The maker's plan is to obtain a Verified listing, consolidate to a single address, and publish. As a Beta Service, signing in with Claude can change and might not be suitable for production use.